**Scope for editing or removing a chat message in a live Zoom meeting?**

Editing and removing are listed with separate granular OAuth scopes. In the scopes reference bundled with the partner-built Zoom plugin for Claude, "Update a live meeting message" uses `meeting:update:live_meeting_chat_message` and "Delete a live meeting message" uses `meeting:delete:live_meeting_chat_message`. The two share a resource name and differ only in the action. Each has an `:admin` variant, and neither is listed with `:master`, so the full set is:

```
meeting:update:live_meeting_chat_message
meeting:update:live_meeting_chat_message:admin
meeting:delete:live_meeting_chat_message
meeting:delete:live_meeting_chat_message:admin
```